An analytics question often has just one right answer drawn from one right source, and nothing deterministic can prove its correctness. A coding task, by contrast, sits in an open-ended solution space where a model's creativity pays off and where tests and documentation naturally guard against hallucination. Anthropic draws this contrast between analytics agents and coding agents in "How Anthropic enables self-service data analytics with Claude" (June 2026), under the heading "Data is not software".